Hannah, a site reliability engineer, looks after Claude Code for her team. She has two chores. She wants automatic updates never to install a release older than the one her team tested, and her telemetry collector expects headers that change regularly, which she has been pasting in by hand.

`minimumVersion` takes care of the first: it keeps Claude Code's auto-updates from installing anything below a given version. Hannah sets it to the release her team tested.

`otelHeadersHelper` takes care of the second: it generates rotating OpenTelemetry headers with the user's own command. Hannah points it at the script that already produces her collector's headers.

Claude Code accepts both keys in any settings file, which covers user (`~/.claude/settings.json`), project (`.claude/settings.json`), local (`.claude/settings.local.json`), and managed settings that an organization deploys.